Server-side `fallbacks`, `RefusalFallbackMiddleware` and a hand-written retry are the three refusal fallback mechanisms open to users of the Anthropic PHP SDK, and the provider determines which applies. The `fallbacks` parameter, sent on the Claude API's beta messages call with the header `server-side-fallback-2026-07-01`, fits wherever the server supports it. `RefusalFallbackMiddleware` covers providers that lack server-side support by having the SDK retry `->beta->messages` calls. `MantleClient` for Amazon Bedrock and `Foundry\Client` for Microsoft Foundry are the exceptions: through at least SDK 1.22.0 they have no `->beta`, and the developer writes the retry.